A freelance web developer works alone and often runs long Claude Code sessions late in the day. He has no colleague looking over his shoulder, and he worries that both he and Claude will overlook something while concentrating on the main task.

Claude Code 2.1.287 added a feature for this, called You should know. It is a built-in mod, a mod being a plugin that modifies deeper behavior of Claude Code. A side agent watches the user's back and flags things that the user or Claude might miss. He turns it on with this command:

```
/plugin enable cc-plugin-you-should-know@builtin
```

The feature comes with a condition: it is for first-party sessions with telemetry on. Before enabling it, he should check that his session meets both parts of that requirement.